**Is there a second check I can add so a Claude federation rule doesn't lean entirely on parsing GitHub's `sub` string?**

There is: verify the owner as its own claim. GitHub Actions identity tokens include `repository_owner` alongside `sub`, and a Workload Identity Federation (WIF) rule can match on it under `claims`:

```json
"match": {
  "subject_prefix": "repo:your-org/your-repo:ref:refs/heads/main",
  "audience": "https://api.anthropic.com",
  "claims": {
    "repository_owner": "your-org"
  }
}
```

The `sub` claim packs the owner, repository and trigger context into one string. Pinning `"repository_owner": "your-org"` explicitly is a defense-in-depth measure against edge cases in parsing that string. It names only the owner, so keep a narrow `subject_prefix` too, such as the one above for pushes to `main` in a single repository.